All of Marco's authentication tests pass, but he worries that someone could hammer the login form with guesses, and the error handling feels thin. He wants improvements without breaking what already works.

Anthropic's guide "Scaling agentic coding across your organization" handles this in Step 5 of its test-driven development example, titled "Refactor and enhance with Claude Code". It follows the green phase, the step in which all tests are expected to pass. The example prompt reads:

```
claude-code --task "Review the authentication system for security improvements, add rate limiting for login attempts, and enhance error handling. Maintain all existing test compatibility"
```

The prompt makes three requests: a security review, rate limiting on login attempts, and better error handling. Its last sentence sets the constraint that the changes stay compatible with every existing test, which addresses Marco's fear of breakage.